Rafael, a grant writer, started pasting what Claude had remembered about his style and his projects into a text file, planning to retype it all after his nonprofit moved Claude Desktop from a cloud provider to Claude Enterprise.

He may not need the file. Where Anthropic has turned on memory migration for the organization and `importThirdPartyHistoryIntoOrgUUID` is deployed on the computer, Claude copies the memory notes it kept for him in Claude (third-party), the app on the cloud provider, along with the project memory of migrated projects. The notes are copied word for word, and Rafael doesn't choose or review them first. They land in Claude Enterprise on the same computer, as his memory there and as each migrated project's memory. Tasks in Claude Enterprise can read the copied notes, so their content can reach Anthropic with those tasks.